Compare two Claude API workloads: a lookup bot that makes one small tool call and answers, and a coding agent whose history fills with large file reads over many turns. Only the second has results that pile up and compound in cost. For the first, context editing, compaction, client-side pruning and subagents would be machinery that never fires. The cost profile is what tells the two apart, and it decides whether this set of levers, agent-loop hygiene, is worth adding.